To find where a setting lives in the practice profile of Anthropic's Commercial Counsel plugin (commercial-legal, in the claude-for-legal repository), match it to its group. The status of Ironclad, DocuSign, Slack or document storage, with fallbacks, falls under Integrations. Matter workspace paths, the intake path and renewal watcher cadence sit in Workflow. Document format, signature block, renewal-alert channel and deviation-log format belong to House style. Redline style, explanation depth and the default for producing a stakeholder summary are Review preferences. The skill that edits these groups is `/commercial-legal:customize`.